Henrik maintains a logistics service and opens feature branches in separate git worktrees. He wants to know how his background-scene plugin decides which project a worktree session belongs to, and where to look when it seems to decide wrongly.

Anthropic's Theme examples plugin asks Claude Code for the session's folder and repository, then looks from the project folder upward for an entry named `.git`. It opens no file while doing so.

It writes a line to Claude Code's debug log saying how it found the project, and another whenever that changes. Those lines contain no path, and the log is kept when Claude Code runs with debugging on, so Henrik should turn debugging on to read them. If a background step fails, the plugin adds a dim line with the error's own words to the transcript. That line is not sent to Claude.